Museum staff rely on an assistant that handles a dozen jobs, from exhibit labels to loan paperwork to tour scripts. Its developer wrote a keyword router that guesses which manual to inject into each prompt, and the guesses are often wrong.

Agent Skills replace that router. Each job becomes a directory containing `SKILL.md`, whose YAML frontmatter holds a `name` and a `description`. At startup, those two fields from all Skills are loaded into Claude's system prompt. Everything else waits on the filesystem: Claude reads `SKILL.md` and any supporting files on demand, using bash Read tools.

A request for a tour script therefore brings in the tour instructions, while the loan procedures stay unread. Because Claude uses the `name` and `description` when determining whether to trigger a Skill, each should state clearly what the Skill does and when it applies.